After a trade show, an event-production company's developer hears that several crew members used Claude on rented laptops, since returned. His draft fix is blunt: delete each person from the company's Claude Enterprise (claude.ai) organization and invite them back.

Nobody needs to be deleted. The Admin API has an endpoint, in beta, that signs a member out everywhere and leaves them in the organization:

```
POST /v1/organizations/users/{user_id}/sign_out
```

His original plan used a different call with a different result. `DELETE /v1/organizations/users/{user_id}` removes the member, which suits someone who has left the company. The crew are staying, so the sign-out call fits.

Paths sit under `https://api.anthropic.com`. Member `POST` and `DELETE` endpoints take an Enterprise Admin API key with the `write:members` scope, and each person's `user_id` can be found by looking up their email address through `GET /v1/organizations/users`.